**Q: I run security for our company, and the budget conversation keeps ending in "let's add agent controls later if something goes wrong." What case does Anthropic make to people in my seat?**

Anthropic's guide "Zero Trust for AI Agents" addresses security leaders directly with three points. The compliance deadlines are real. The threat landscape is moving. And, most relevant to your budget discussion, "retrofitting controls after an incident costs more than building them now." That last claim is the guide's answer to waiting until something breaks: by its account, delay is the more expensive path. The guide also presents its framework as a concrete starting point for a security leader's team.